**Names of the enrichment tools in Apollo's Claude connector?**

The Apollo.io listing in the Claude marketplace shows three tools with "enrich" in their names:

- `apollo_enrich_organization`
- `apollo_enrich_person`
- `apollo_bulk_enrich_people`

Enrichment means adding details to a record about a person or a company. Apollo's listing says the connector enriches people with work emails and, where available, phone numbers, and that revealing phone numbers uses additional credits. It enriches companies using their website domains to find industry, headcount, revenue, and funding details. Going by the names, one of the three tools concerns organizations and two concern people, one of those in bulk.